Can you name every domain that should receive a key? The answer picks the host scope for an environment-variable credential in a Claude Managed Agents vault. A Notion key that only ever goes to `api.notion.com` has a known destination, and listing it means the key is never sent to an unauthorized host. That strongly recommended setting is `networking: {"type": "limited", "allowed_hosts": [...]}`. For the other case, where the domains can't be listed ahead of time, the credential accepts this instead:

```json
"networking": { "type": "unrestricted" }
```